**If I leave all camera movement out of my Seedance prompts, the clips will come out frozen like stills, won't they?**

No, not according to the QuickDesign skill in anthropics/claude-plugins-community. Its first-frame reference says Seedance R2V, the reference-to-video mode (QuickDesign's CLI lists Seedance 2.0), supplies natural micro-motion without being asked: the subject breathes, turns the head slightly and gestures with the hands, and there is ambient parallax. Because that movement arrives by itself, QuickDesign reduces prompt design for a multi-segment video to one decision per segment, which is choosing the starting frame, and leaves the rest of the motion to Seedance.